Last spring, an IT administrator at a school network changed how teachers share their homemade skills with the whole Claude organization. Now he is looking at an older submission and cannot remember whether approval was needed on the day it came in. Today's setting doesn't tell him.

The answer is stored in the Compliance API activity feed, `GET /v1/compliance/activities`. An `org_library_submission_created` activity is recorded when a member submits their own skill or plugin to the organization library, and its `publish_policy` field holds the organization's Publishing setting when the submission was made. The value "review" corresponds to Requires review, and "open" corresponds to Open. The enum also includes "off" and "unspecified", so a script reading the field should handle four values. The decision itself, and whether a reviewer made it, is recorded separately as `org_library_submission_resolved` with the same `library_submission_id`.